An ML platform engineer has a coordinator agent that delegates to several specialists and sometimes escalates to a more capable model. Her cost script sorts the retrieved threads into "specialist work" and "escalations" by comparing names, and she wants a sturdier test.

Claude Managed Agents (beta header `managed-agents-2026-04-01`) provides one. The escalation target is an advisor, a `{"type": "advisor", "model": ...}` roster entry, and an advisor thread carries that entry as its `agent` because no Agent resource backs it. Checking that `thread.agent.type` equals `"advisor"` is the reliable way to tell a platform advisor thread from an ordinary child thread, more reliable than the name `anthropic.advisor`. In the Python SDK (`anthropic>=0.121.0`):

```python
BETAS = ["managed-agents-2026-04-01"]
thread = client.beta.sessions.threads.retrieve(thread_id, session_id=session.id, betas=BETAS)
if thread.agent.type == "advisor":
    print("advisor consultation:", thread.id)
```